**Getting a ranked list of people at an account in Common Room**

Producing 5–10 ranked people at a company takes a `commonroom_list_objects` call on Contact, separate from the Organization call and filtered with `companyWebsite` `eq` the domain. Ranking uses a contact lead score, `ls_*`, in descending order; organization scores show up too, so the LeadScore list has to be checked. A workspace without a contact score falls back to `latest_activity`. For each person the request asks for `title`, `leadScores`, `jobChangeDate`, `previousCompany` and `recentActivities`. The Common Room plugin's `account-research` skill prescribes this query.